The `stop_reason` field on a Claude Messages API response tells your code what to do next in a tool loop, the series of requests behind an answer that uses a tool. A value of `"tool_use"` calls for another request. A value of `"end_turn"` closes the loop. The API can return other stop reasons as well, so these two values do not cover every response.

```json
{ "stop_reason": "tool_use" }
```

```json
{ "stop_reason": "end_turn" }
```